How much a Zoom Video SDK bot on Linux tears down after an early error depends on where it failed. If initialization fails, the example only destroys the SDK object before returning:

```cpp
ZoomVideoSDKErrors err = video_sdk_obj->initialize(init_params);
if (err != ZoomVideoSDKErrors_Success) {
    printf("Failed to initialize SDK: %d\n", err);
    DestroyZoomVideoSDKObj();
    return 1;
}
```

A failed join, signaled by a null `IZoomVideoSDKSession*` from `joinSession()`, leads to `cleanup()`, then `DestroyZoomVideoSDKObj()`, deletion of the delegate, and a return value of 1. Both paths appear in `main.cpp` of the partner-built Zoom plugin's Session Join Pattern example in anthropics/knowledge-work-plugins.